**Decision Guide: When to Use the what-if-the-detective-built-this Skill**

The Claude marketplace plugin What If the Detective Built This, by Lex, includes a skill named `what-if-the-detective-built-this`. The questions below come from how the plugin and its skill are described in the marketplace, and they help decide whether the skill fits a situation.

**Is a payment awaiting approval, or is someone about to act on a claim?** The skill's description says it is used to investigate suspicious results before approving a payment or acting on a claim. The timing matters: the investigation belongs ahead of the approval or the action. This matches the stated aim of the whole plugin, which is to learn what actually happened before anyone acts.

**Has a partner reported growth that your records do not show?** The description gives this as a case for loading the skill. It names a partner reporting a jump in signups, sales or traffic while your own activity records disagree. The case has two parts, the partner's reported jump and the conflicting records on your side.

**Do you want a verdict stated plainly?** The plugin's listing says it gives a plain-verdict review when asked to have the Detective take a look, so that request is the one to make when a review is what you need.